Viktor, a site reliability engineer, plans to make his liveness check smarter: kill a Claude Code host's process if too much time has passed since it last checked in with Anthropic.

That plan would misfire. In a Claude Code self-hosted environment, in public beta on Team and Enterprise plans, the runner executes cloud sessions and reports `last_poll_age_ms` in its `GET /healthz` body. The number measures time since the last successful poll, so it climbs whenever the runner can't reach Anthropic, even though the process is alive. Viktor should leave the liveness probe on the HTTP status code, which is `200 OK` while the process lives, and put `last_poll_age_ms` into an alert so that a person hears about stalled polling.